**Case Study: Quora Tests Claude Opus 4.6 with Dynamic Filtering**

Poe, made by Quora, is one of the largest multi-model AI platforms. Through a single interface it gives millions of users access to over 200 models. Quora's internal teams tried Claude Opus 4.6 with dynamic filtering, a feature of Anthropic's web search and web fetch tools in which Claude writes and runs code to filter results before reading them.

The difficulty that the feature targets comes from how basic search tools work. An agent makes a query, brings the results into context, fetches full HTML files from multiple sites, and reasons over all of it before answering, which makes web search highly token-intensive. Anthropic holds that the retrieved context is often irrelevant and that response quality suffers as a result.

Gareth Jones, Quora's Product and Research Lead, reported that Opus 4.6 with dynamic filtering "achieved the highest accuracy on our internal evals when tested against other frontier models." He also described how it worked: "The model behaves like an actual researcher, writing Python to parse, filter, and cross-reference results rather than reasoning over raw HTML in context."

Quora's finding rests on its own internal evaluations. Anthropic's separate evaluation, published February 17, 2026, included BrowseComp, a benchmark that asks an agent to navigate many websites in search of one specific fact that is deliberately hard to find online. There, dynamic filtering lifted the accuracy of Opus 4.6 from 45.3% to 61.6%, and that of Claude Sonnet 4.6 from 33.3% to 46.6%.